A domain block in Claude Tag (Claude in Slack) stops requests that a channel's sandbox sends through Agent Proxy to a host the channel could otherwise reach. One bundle can, for example, allow `*.example.com` and block `uploads.example.com`. In an Anthropic-hosted environment, the block doesn't affect GitHub API requests or git operations, which go through a separate GitHub proxy. Sessions behind a self-hosted Agent Proxy have their own limits on blocking GitHub hosts.